Between centrifuge runs, a protein chemist gets waits of five or ten minutes that are too short for real work. She has tried to learn about AI from long recorded lectures, but she never has an uninterrupted hour and forgets what she only watched.

The lessons in AI Fluency for Scientists, a beta course on Claude Academy, match those gaps. Each lesson takes 2 to 7 minutes, so one fits inside a typical wait at the bench. Most of the lessons are hands-on exercises done in Claude, which means she spends the time trying things herself rather than only reading or watching. Across 40 lessons the course adds up to roughly 3 hours, which she can work through a lesson or two at a time.